**Q: We don't have a CLAUDE.md yet. Do we need to write one before we can build a skill for a company policy?**

You don't. A policy skill for Claude Code has no required prerequisites. A CLAUDE.md file is helpful because it holds the agent's working knowledge inside the repo, but a skill works without one. What you do need is on the organizational side: one policy, a named person who owns it, and a written source of truth that states it. An engineer writes the skill's SKILL.md from that written policy, and the named owner is the one who signs off when the skill changes later. If your policy lacks an owner or a written version, settle that first.